Someone who wants to find Zapier actions, turn them on, and run them directly from their client can look in the Claude marketplace for a plugin with that purpose. Its listing puts the offer in one sentence: "Discover, enable, and execute Zapier actions directly from your client." The plugin is simply named Zapier, and its address is claude.com/marketplace/plugins/zapier.